**Answering warehouse questions with charts in a channel thread**

A team that keeps its data in Snowflake may want to ask questions about that data in a channel and see charts come back in the same thread. Claude Tag supports this through its Snowflake connector. After an admin connects it, Claude can query the warehouse on a read-only basis from every channel that has the connector turned on.